**Annotated transcript: a camping trip, planned with the Claude for commerce shopping agent**

The shopping agent from the open-source Claude for commerce blueprint runs inside a store's app. Commentary follows each customer message.

> **Customer:** We're four people camping for a weekend, and I can spend $600. What do we need?

This is planning toward a goal. The agent assembles a coordinated set of items for the trip and fits it to the budget, then shows the plan as a UI component rendered in the conversation.

> **Customer:** I need a tent that handles rain. Which of these is best?

The agent searches the catalog, narrows the described need to a shortlist, compares the finalists, and recommends one. Any price or availability it states is taken from a tool result in this conversation.

> **Customer:** Add the one you recommended.

The cart write is accepted because a catalog tool returned that product ID earlier in the session. An ID that neither a catalog tool nor an order tool had returned in the session would not be accepted.

> **Customer:** Can I return it if it's too small? And where's my stove order?

Return, policy, delivery, and order answers come from the store's own order and policy systems. Order status, like products, comparisons, and the cart, can appear as a component.

> **Customer:** Remember that I prefer lightweight gear.

Because the customer asked, the agent keeps the preference and applies it in later sessions.

Grounding, cart and checkout semantics, and presentation are the kinds of rules the agent needs on most turns. The blueprint therefore keeps them in the system prompt instead of an on-demand skill.